**Writing labels, errors and thank-you messages for a form**

A website form carries several kinds of text: labels on its fields, a call to action (CTA), consent wording, error messages for failed validation, and a thank-you message. All five appear as writing tasks in one entry of the Claude plugin marketplace. That entry belongs to Form Design & Copy, the plugin by Automations.app for designing forms and writing their copy.